Add-ons to the Anthropic Java SDK come in two kinds: cloud platform integrations and the client-side MCP helpers. Each ships as its own artifact and is installed next to `anthropic-java`, which stays in the build because it provides the client class `AnthropicOkHttpClient`. Both dependencies must carry the same version number. In this Gradle example the add-on is the MCP helper artifact, and both lines say 3.27.0.

```kotlin
implementation("com.anthropic:anthropic-java:3.27.0")
implementation("com.anthropic:anthropic-java-mcp:3.27.0")
```